A developer at a verified organization prototyped a log-investigation agent on Claude Fable 5.1 and now wants to swap in Claude Mythos 5.1. The agent rewrites earlier turns to save space, and part of the company's stack uses Claude Platform on AWS.

Claude Mythos 5.1 (`claude-mythos-5-1`), the previous Mythos, is the same model as Claude Fable 5.1 in capabilities, limits, per-token pricing and API behavior, with one exception. The history-editing check, which concerns conversations whose earlier turns were changed, is enforced by default on the Claude API, Vertex and Foundry. Rewriting that passed on Claude Fable 5.1 should be removed first.

Availability is narrower too: only verified organizations get it, and Claude Platform on AWS does not offer it. Since the agent is new work, `claude-mythos-5-2` is preferred where the organization has access, and `claude-fable-5-2` otherwise.